**Does enforce-voice check its own draft?**

Yes, validation is a separate step. With the `/brand-voice:enforce-voice` command in Tribe AI's Brand Voice plugin for Claude Cowork, Claude first generates the content, applying four kinds of guidelines: voice, tone, messaging and terminology. The next step has Claude validate that output against the brand's do's and don'ts. These are the third and fourth of seven steps the command lists once guidelines are loaded, and both come before the content is presented to you.